A value that an MCP server pre-fills in an elicitation form, such as a CC address for an email reply, does not decide what the server receives. What data goes to the server remains fully in the hands of the client, whether or not the request carried a `default`. Elicitation here means the Model Context Protocol's on-demand request for user input. This guarantee was listed as "Client Control" in SEP-1034, created on 2025-07-22, as one reason that defaults add no new security concerns. The Final SEP leaves out later protocol changes, which the current specification covers.